Salesforce, HubSpot, Zoho, Pipedrive and SalesLoft are the five destinations to which enriched records can be pushed from Claude with the Lusha plugin. Before the push, gaps in emails, phone numbers and firmographics are filled. If Lusha itself finds no match for a record, a feature named waterfall enrichment brings in additional sources.